tau2-bench, the maintained repository of Sierra's τ-bench benchmark, has three prerequisites in the setup guide for Anthropic's Picking the Right Model workshop: Python 3.12 or 3.13, an `ANTHROPIC_API_KEY`, and `git`. The Python range is a hard requirement that comes from the project's `pyproject.toml`. The installed version can be checked with this command:

```bash
python3 --version
```